**Key outputs of nf-core sarek and atacseq**

The nf-core sarek (variant calling) and atacseq (chromatin accessibility) pipelines each have two key output locations, according to the nextflow-development skill in the bio-research plugin of Anthropic's knowledge-work-plugins repository. sarek writes VCF files to `results/variant_calling/*/` and BAM files to `results/preprocessing/recalibrated/`. atacseq writes peak calls to `results/macs2/narrowPeak/` and coverage tracks to `results/bwa/mergedLibrary/bigwig/`.